Refusals over approval come back as 400 errors when a platform sends requests through a workspace with Enterprise Frontier Safeguards (EFS) turned on. To learn which refusal occurred, read the `error.details.error_code` field, which holds one of these values:

- `storage_not_approved`
- `human_review_exemption_not_approved`
- `access_transparency_not_approved`

The last value isn't limited to EFS workspaces: a platform on Claude Platform can see it in its workspace without EFS as well.